"You" (or "Your") is a defined term in the Claude for Legal Individual Contributor License Agreement v2.2. It means the copyright owner, or the legal entity authorized by the copyright owner, that is making the agreement with Anthropic, PBC. When the party is a legal entity, the entity making a Contribution is considered a single Contributor together with all other entities that control it, are controlled by it, or are under common control with it.